**`analysis.json` in skill-creator**

`analysis.json` is one of the JSON files defined for skill-creator, a plugin in the GitHub repository anthropics/claude-plugins-official that creates skills, improves existing ones and measures their performance. The file is the output of the post-hoc analyzer. Its location is given relative to the grading directory, written as the placeholder `<grading-dir>`:

```
<grading-dir>/analysis.json
```

The schema appears in the plugin's reference document `references/schemas.md`, alongside schemas for files such as `grading.json`, `benchmark.json` and `comparison.json`.